**Opening a TypeScript MCP server to other hosts**

To accept traffic beyond localhost, a TypeScript Model Context Protocol (MCP) server built on Express needs a new address in `app.listen`, plus settings for which hosts and browser origins it allows. Both lists hold bare host names, without scheme or port. A server with no browser clients should still supply an origins list, left empty, since omitting it means the SDK skips the `Origin` check. Stack traces stay away from clients when `NODE_ENV=production` is set. The settings are `host`, `allowedHosts` and `allowedOrigins`, all passed to `createMcpExpressApp`.